The chat preview of an Excel spreadsheet created by Claude shows basic table structure. The actual file contains working formulas, formatting, color-coded cells and typography that may not appear in chat. Before asking Claude for changes, download the spreadsheet and open it to see the full sheet with all of its formatting intact.